**I'm porting a script that lists memory versions from the Claude API to AWS and Google Cloud. Surely each platform has its own beta flag and version date?**

No, those two headers stay as they are. List Memory Versions, the beta endpoint that returns a memory store's version history, is shown with the same pair on all three platforms: the Claude API, Claude Platform on AWS, and Google Cloud (Anthropic managed).

```
anthropic-version: 2026-10-21
anthropic-beta: agent-memory-2026-07-22
```

The parts of your script that do change between platforms are the URL, the authentication method and, on AWS and Google Cloud, the way the workspace is identified. The beta value `agent-memory-2026-07-22` and the version value `2026-10-21` carry over untouched.